Eighty percent of registrants for Anthropic's small business workshops ran companies of 5 to 50 employees, skewing toward the physical economy: construction, manufacturing, logistics, trades and the professional services firms serving those industries. Many owners and operators without a software background were using AI to build tooling for their specific pain points, the pattern Lina Ochman found most surprising. Her September 10, 2026 article presents this as Lesson 1 of the Claude SMB Tour: "AI levels the playing field for non-technical entrepreneurs and their employees."